**The `ce-connectors-2026-09-16` beta header**

`anthropic-beta: ce-connectors-2026-09-16` is the header that every request to `GET /v1/organizations/connector_requests` in the Claude API must include. That endpoint, List Connector Requests, lists members' requests for connectors in claude.ai's connector directory and belongs to the Connectors API, a beta for Claude Enterprise organizations only. A request sent without the header returns `404`, exactly as if the endpoint did not exist.

```
anthropic-beta: ce-connectors-2026-09-16
```